**Worked example: a chat-only Claude Desktop configuration meets the new default**

Consider a company that uses a current version of Claude Desktop through Amazon Bedrock. Its admin configured chat on and Claude Cowork off, set `chatSessionRetentionDays`, and never gave the `desktopHome` setting a value.

*Step 1: read the unset value.* For organizations on Amazon Bedrock, Google Cloud, or Microsoft Foundry, an unset `desktopHome` now reads as `standard`. That value turns on unified Claude, the combination of chat and Cowork in Claude Desktop. The company's users, who had only chat of the two, now get Cowork too.

*Step 2: follow a message.* One employee works on a device that can run Cowork. Her message opens a Cowork session, which follows her Cowork settings. A second employee has a device that cannot run Cowork, so his message opens a chat.

*Step 3: check retention.* The admin has already set `chatSessionRetentionDays`. Anthropic's guidance for that case is to set `coworkSessionRetentionDays` as well, so the admin adds it.

*Step 4: weigh the off value.* Suppose the admin thinks of setting `desktopHome` to `off` in order to get back to chat alone. That value has a wider effect: it turns off chat and Cowork together and leaves Claude Code. The employees would lose chat along with Cowork, so `off` does not restore the earlier chat-only arrangement.